**Session memory compaction for long Claude conversations**

A conversation with Claude can run long enough to exceed the context limit, and when it does, important information is lost. Coding assistants, creative writing tools and customer service agents all face this problem, and in each of them managing session memory is what keeps continuity and quality. The Claude Cookbook recipe "Session memory compaction", published January 16, 2026, teaches a way to handle it in Python with the Anthropic SDK.

Two terms matter. *Session memory* is a structured summary of the conversation so far. *Compaction* is the step in which the long conversation is compressed into that summary so work can continue.

Timing separates good handling from bad. A reactive application waits until the context is full and only then deals with it, so the user meets a jarring interruption at the limit. The recipe's approach is proactive: the application builds session memory in the background while the conversation goes on, so compaction is instant when it is needed.

This is called *instant compaction*, and it relies on background threading. Because a background thread builds the memory ahead of time, the user has no wait at the moment of compaction. The recipe sets instant compaction beside traditional compaction as two strategies, and the use case decides which one fits.

Background memory updates have a cost, so the recipe applies prompt caching to them and reports that this lowers the cost of those updates by about 80%. Caching has a condition: the message prefix structure must be identical between requests. To meet it, the recipe converts the content of every message to list format, a list of text blocks, so the structure stays consistent from one request to the next.